The cookbook-audit style guide in the anthropics/claude-cookbooks repository states the purpose of a notebook's introduction this way: "Frame the notebook around the problem being solved and the value delivered, not the machinery being built." Authors get some choice in how they open. The first lines may lead with a problem, or they may lead with a value, but the guide rules out leading with the machinery.